**Troubleshooting: a custom Claude for Android widget isn't showing new content**

This entry covers the home screen widgets that Claude builds on request in the Android app, a beta feature on the Pro, Max, and Ultra plans. Match what you see to a cause below.

**The data looks a little old.** This may be normal. New data usually loads every 15 to 60 minutes, including while the screen is off, and less often when nobody is using the phone.

**It refreshes only when you touch it.** Check Battery Saver. While that setting is on, the widget updates only when you tap one of its buttons or open Claude.

**It says "Update in Claude."** The Claude app needs to be opened while online at least once a week. If it isn't, content from connected apps, Claude, or a scheduled task can stop arriving. The scheduled task itself goes on running until you delete it.

**It says "Daily limit reached."** The widget has used its 30 requests to Claude for the day on this device. Each answer it receives also counts toward your plan's usage limits.

**It says "Usage limit reached."** You are past your plan's limit and have no usage credits. After you add credits, the message can linger for 30 minutes or more.

**It won't load, or a new version won't install.** Look for "Fix with Claude," which may appear in these cases. You can also describe the problem in the chat where you made the widget, or in the Tell Claude what to change box on the widget's page. To reach that page, tap the widget outside its buttons or tap it in Artifacts.